# Design note: how our team runs complex tasks in Claude Code

**Decision.** Complex work in Claude Code starts in plan mode and returns to plan mode whenever it goes wrong. We are adopting this from the practices of Anthropic's Claude Code team.

**The flow.** Pressing **Shift+Tab** cycles Claude Code into plan mode. From there the sequence has four stages:

1. Enter plan mode.
2. Refine the plan.
3. Switch to auto-accept edits.
4. Claude executes.

The engineer's effort belongs in the plan. The aim is a plan good enough for Claude to one-shot the implementation, finishing it in one pass.

**When execution goes sideways.** We considered steering Claude with corrections while it works and rejected that as our default. The recommendation we follow is to switch back to plan mode the moment something goes wrong and to re-plan, rather than course-correct mid-stream.

**Verification.** Every plan should say how Claude will check its own output. The Claude Code team calls verification the single most impactful of its tips and says that someone who takes up just one practice should take up this one. We therefore treat a plan with no such check as unfinished.

**Session names.** No naming step is required, since Claude Code automatically names the session after plan mode according to the work under way. Engineers who already know what a session should be called can set the name upfront:

```
claude --name "auth-refactor"
```